**Q: First time doing this. Where do I even begin with signing in with Claude for my connector, and can anyone use it as soon as I've made the app?**

Begin in the Claude Console, under **OAuth apps**. Create a sign-in app there, or open the existing one if your product already uses one, and then set it up for your connector. That is the first step in adding Claude as a sign-in option, a feature that is in beta.

A new OAuth app isn't open to everyone. It starts in testing, a state in which only the app's test users can sign in. Other Claude users can sign in only after you publish the app, which comes later, once you have written the sign-in code and tested the connector.